More than 750 workspaces on a Claude API telemetry destination's list blocks two kinds of edit: switching the workspace scope to a different type, and sending `workspace_ids`. The API refuses either one for as long as the list is above that count. The scope decides which workspaces the OpenTelemetry destination covers, and an update supplies it in the form used at creation, through the non-nullable `workspaces` parameter of `POST /v1/organizations/telemetry_destinations/{destination_id}`.